# Worked example: reading a coordinator agent at two versions

Suppose a team wants to compare the multiagent setup of a Claude Managed Agents agent at version 1 with its current setup. The `anthropic_beta_agent` data source in the Anthropic Terraform provider (public beta, source address `anthropics/anthropic`) can read both.

```hcl
variable "agent_id" {
  type = string
}

data "anthropic_beta_agent" "first" {
  agent_id = var.agent_id
  version  = 1
}

data "anthropic_beta_agent" "latest" {
  agent_id = var.agent_id
}

output "first_multiagent" {
  value = data.anthropic_beta_agent.first.multiagent
}

output "latest_multiagent" {
  value = data.anthropic_beta_agent.latest.multiagent
}
```

Both blocks set `agent_id`, the String that uniquely identifies the agent and the only argument the data source requires. They differ in `version`, an optional Number. The `first` block asks for version 1, the lowest value allowed when the argument is specified. The `latest` block omits it and so receives the most recent version.

Each output shows `multiagent`, the multiagent orchestration configuration. A null result tells the team that the agent is single-threaded at that version. The attribute's schema has two nested attributes, named `coordinator` and `multiagent_20261001`.

For a coordinator, the list to examine is `multiagent.coordinator.agents`. It holds the agents that the coordinator may spawn as session threads, and each one is resolved to a specific version. Every entry has two nested attributes, `advisor` and `agent`. The `advisor` attribute exposes `model`, the advisor model id, while `agent` exposes an `id` String and a `version` Number.